# Four Ways for Government to Use Claude: A Comparison by FedRAMP Status

Anthropic lists four offerings for government organizations. They differ in where Claude runs and in whether the offering carries FedRAMP High authorization, the authorization that Anthropic's government offerings are sorted by.

| Offering | Where it is delivered | FedRAMP status |
|---|---|---|
| Claude for Government | Claude Desktop app, connected to a dedicated government environment | FedRAMP High authorized |
| Claude API | AWS GovCloud and Google Cloud | Authorizations up to FedRAMP High |
| Claude Code and Claude Desktop | The organization's own cloud | FedRAMP High follows the region |
| Claude Enterprise | For government uses that don't require FedRAMP | "Not FedRAMP authorized today" |

**Claude for Government** is Anthropic's FedRAMP High authorized product. People use it in the Claude Desktop app, which provides Chat and Claude Code. The app connects to a dedicated government environment that sits inside Palantir's FedRAMP High boundary.

**The Claude API** reaches government through two cloud providers. On AWS GovCloud and on Google Cloud, it is available with authorizations that go up to FedRAMP High.

**Claude Code and Claude Desktop** can also be obtained through an organization's own cloud. On this route, FedRAMP High authorization depends on the region.

**Claude Enterprise** is the exception among the four. Anthropic's Claude for government page describes it as not FedRAMP authorized today and positions it for government uses where that authorization is not a requirement.

The Claude Desktop app and Claude Code therefore appear in two rows of the table. With Claude for Government they work through the environment inside Palantir's boundary, and with the own-cloud route their authorization follows the organization's region.